**Adding response redaction without replacing the Claude Desktop policy**

Newly deployed Claude Code managed settings can take the place of the policy that Claude Desktop on third-party (3P) applies, sandbox included. This matters when an administrator wants model response text redacted from the OpenTelemetry export, because the control for that lives in Claude Code's managed settings. Anthropic documents a procedure for adding a key to those settings, and it should be followed here. Location matters as well: use the managed settings with the highest priority on the device, and don't use a per-user Windows registry policy. The variable to add is `OTEL_LOG_ASSISTANT_RESPONSES`, set to `0` (Claude Desktop 2.37337.1 or later).